**Four ideas, two that worked: what runs next**

Say a developer has four ways to speed up a Claude API agent: prefetching data, running read-only tool calls concurrently, deferring unused input and streaming. Each was compared on its own with the unchanged configuration, and two shortened the wait. Adding those two gains on paper would be unreliable, since the effects of latency changes are not simply additive. The next measurement switches both on at once. Solo tests first, then a joint test of the helpful ones, make up the two-stage approach.